An IT administrator at a furniture maker keeps getting the same question from staff: who gets the extra usage that comes with the new model? Her company has a legacy seat-based Enterprise plan with a mix of seat types, and some employees also have personal accounts.

Eligibility for the Claude Fable 5.2 launch offers, which start November 9, 2026, depends on plan and seat. Pro, Max, and Ultra plans qualify, as do standard and premium seats on Team plans and premium seats on legacy seat-based Enterprise plans. The Free plan, standard seats on legacy seat-based Enterprise plans, self-serve Enterprise plans, and usage-based Enterprise plans are excluded. Fable limit resets, which restore usage spent on Fable models, aren't available on HIPAA-ready Enterprise plans.

At her company, only premium seat holders are covered, and employees whose personal account is on the Free plan get nothing there.